The weekly quality chart for Ravi's Claude Code plugin has an odd point on a day when nobody changed the plugin. The job log shows that the tests stopped before they were all done.

The JSON result of `claude plugin eval` (Claude Code v2.1.269 or later) flags this situation. When the suite didn't finish, `partial` is `true` and `partialReason` holds one of three values: `cost_ceiling`, `interrupted` or `auth_failed`. The cost ceiling is the limit set with `--max-cost-usd`.

Partial results should be left out of trend charts, so Ravi's charting script checks the flag before recording a point:

```python
import json

result = json.load(open("results.json"))
if result.get("partial"):
    print("skipped:", result["partialReason"])
else:
    print(result["aggregates"]["overallScore"])
```

Here `results.json` comes from `--json results.json`, and `aggregate-result.json` in the results directory is the same document.